**I script the MCP Inspector against OAuth-protected servers. Which auth flags exist, and do they work in the TUI too? Same question for connecting from a Server Card.**

Both groups are CLI-only, so they need `mcp-inspector --cli`. The auth flags are `--use-stored-auth`, `--stored-auth-only`, `--relogin`, `--no-revoke`, `--wait-for-auth`, `--list-stored-auth`, `--print-handoff`, `--dpop` and `--oauth-debug`. The Server Card flags, used when connecting from a card, are `--server-card <url>` and `--card-var <key>=<value>`.

Neither the TUI nor the web client defines any of these. What the TUI does share with the CLI is a different set, the five OAuth client flags: `--client-config`, `--client-id`, `--client-secret`, `--client-metadata-url` and `--callback-url`. The web client gets those five settings through its Client Settings dialog.